The system prompt of a commerce agent, according to Anthropic's "A guide to the anatomy of effective commerce agents," always holds critical instructions. These include safety and legal rules, brand constraints, and key user facts such as allergies. Product search also lives in the prompt, because nearly every session touches it. Skills, which are instructions loaded into the main agent, carry the long tail of features.